**Choosing among EFS, Enterprise Data Controls and Legacy ZDR**

Three data arrangements for Claude have names that are easy to confuse. They differ in who stores data and in what safety monitoring runs.

| Arrangement | Data handling | Zero Data Retention (ZDR)? |
| --- | --- | --- |
| Enterprise Frontier Safeguards (EFS, beta) | Sealed Safety Data goes to a bucket you own | Yes |
| Enterprise Data Controls | Anthropic stores Sealed Safety Data | No |
| Legacy ZDR | Prompts and responses aren't stored once the API response is returned, except where needed to comply with law or combat misuse | Yes |

Sealed Safety Data means prompts, responses and model reasoning encrypted in Anthropic's format.

**Pick EFS** if your organization is eligible and will supply customer-owned storage. The required bucket in your cloud account is called the Safety data bucket, and you choose it under **Sealed Safety Data storage** on the workspace's Data retention page in the Claude Console. Anthropic Human Review, in which a small, specialized Anthropic team can look at what automated safety monitoring finds, is never on under EFS.

**Pick Enterprise Data Controls** if an EFS-eligible workspace is to remain on Anthropic-managed storage, which is storage run by Anthropic. Those workspaces sit on the Console's **Anthropic managed** card, the default for Claude models that require 30-day data retention. You can attach a customer-managed key (CMEK), and on Claude Platform you can turn Anthropic Human Review off. Neither step makes the workspace EFS or ZDR, because Anthropic continues to hold the Sealed Safety Data.

**Recognize Legacy ZDR** by its safeguards. It applies real-time safeguards but has no automated safety monitoring, the systems that search for misuse patterns across many requests.